**Q: I paused a Managed Agents deployment and can't find a `resume` call. Also, how do I trigger a run myself?**

The counterpart of `pause` is named `unpause`. In the Anthropic Python SDK, the beta methods `client.beta.deployments.pause(deployment_id)` and `client.beta.deployments.unpause(deployment_id)` send POST requests to `/v1/deployments/{deployment_id}/pause` and `/v1/deployments/{deployment_id}/unpause`. Each returns the `BetaManagedAgentsDeployment`.

To run a deployment, call `client.beta.deployments.run(deployment_id)`, which POSTs to `/v1/deployments/{deployment_id}/run`. Its result is a different type, `BetaManagedAgentsDeploymentRun`, so you get a run object back and not the deployment. All three methods take the deployment ID as their only argument.

```python
client.beta.deployments.pause(deployment_id)
client.beta.deployments.unpause(deployment_id)
run = client.beta.deployments.run(deployment_id)
```